During his first week on an infrastructure team, a junior developer is asked to pull a list of agents into Terraform. He wonders which settings he has to fill in before the block is complete.

For the `anthropic_beta_bedrock_agents` data source in the Anthropic Terraform provider (public beta), the answer is none. Its schema has no required arguments, and the five that it accepts are all optional:

- `betas` adds values to the `anthropic-beta` header.
- `created_at_gte` returns agents created at or after a time.
- `created_at_lte` returns agents created at or before a time.
- `include_archived` includes archived agents in the results.
- `max_items` limits how many items are fetched.

He can therefore begin with an empty block and add an argument only when he needs it:

```hcl
data "anthropic_beta_bedrock_agents" "all" {}
```

The agents come back in the read-only `items` list.